Which releases of the team's add-on exist, and in what order did they arrive? Tomás, a release manager at a software agency, needs that history for a changelog he is writing by Friday. The add-on is one of his organization's Plugins, so he can get the history from the Claude API's organization endpoints with List Plugin Versions:

```
GET /v1/organizations/plugins/{plugin_id}/versions
```

He substitutes the Plugin's ID for `{plugin_id}`. The response lists that Plugin's versions newest first, which means the most recent version sits at the top and older ones follow. Tomás wants his changelog to start from the earliest release, so he reads the list from the bottom up.